A property manager is having an assistant built that checks on a repair request two days after filing it and carries on when she answers its messages. She asks her developer how one finished task can lead to the next.

William Hu's Claude Platform guide "Building always-on agents" (November 13, 2026) says that five primitives form a cycle. They are the event inbox (a durable list of events that start work), timers, memory, permissions and the outbox (where outgoing messages wait for delivery).

Two links close the loop. A run, meaning one period of work, can set a timer that wakes the agent again later, which covers the two-day check. When the user replies to a message, the answer comes back as an event in the inbox, and every run starts from such an event. The manager's reply therefore starts another run.